**Q: I'm going through the workflows in Anthropic's re:Invent 2025 coding agent demo one at a time. Was anything wrong with the issue poller, and do I still have to fix it?**

One problem turned up, and LEARNINGS.md says it was already handled. In the archived `anthropics/riv2025-long-horizon-coding-agent-demo` repository, the `check-session-health` job in `issue-poller.yml` was missing its `role-to-assume` setting. According to LEARNINGS.md, this was identified and fixed in the course of deploying the project to a new AWS account, and it is recorded there as runtime issue #16. After that fix, the audit reported no remaining hardcoded values to change in `issue-poller.yml`, unlike the other four workflow files, which each still had at least one must-fix item.